Ravi prefers to learn a file format by reading working samples. He has no warning rules in his project yet and would like to see finished ones before writing his own by hand.

The hookify plugin in Anthropic's claude-plugins-official repository keeps example rule files in its own `examples` directory. When `/hookify:list` finds no configured rules, its instructions point to that location:

```
Check `${CLAUDE_PLUGIN_ROOT}/examples/` for example rule files.
```

The path begins with the variable `${CLAUDE_PLUGIN_ROOT}`, and it differs from the project's `.claude` directory, where Ravi's own rules go. After reading the examples, he can create a file such as `.claude/hookify.my-rule.local.md`, which fits the `.claude/hookify.*.local.md` pattern that `/hookify:list` searches for.